**Q: What's the exact wording for getting Claude to interview me in the scientists' course?**

In the lesson "Let Claude interview you" from Claude Academy's AI Fluency for Scientists (beta), you go to your course chat, where Claude set up your folder and files. Attach the "sharing rules" file from lesson 5, which holds your rules on what to share, and send this:

```
Add the attached “sharing rules” file to my folder.

Then interview me so you can fill in the files you set up for me. Ask one question at a time, ten at most.

Then fill in the files and keep me updated on what you are doing.
```

If you can't locate the sharing rules file, ask Claude for help.